The model×effort walk is the stage of an eval-driven Claude cost-reduction search that probes cells, each a pairing of one model with one effort level. It stops itself when two conditions hold together. First, no unprobed cell has a projected cost under that of the incumbent, the best configuration so far. Second, the extension trigger, the condition for extending the walk, is quiet. With both met, the incumbent is the answer.